**`input_tokens_per_minute_cache_aware` at the organization level (Claude API)**

`input_tokens_per_minute_cache_aware` is a Claude API rate limiter type that does not count cache reads. On current Claude models, it is usually the type of an organization's input-token rate limit. The API reference says "usually", so this is the common case on current models and not a guarantee. The contrasting type, `input_tokens_per_minute`, counts every input token, including those read from the cache.